**What the ERP scope part of a plant profile contains**

Claude for Manufacturing is an Anthropic plugin of skills for plant work such as quoting and breakdown diagnosis. Its `onboarding` skill records what a plant's ERP (enterprise resource planning system) holds in the `## Plant context` block, under the heading `### ERP scope`. The skill's reference file `erp-scope.md` closes with a filled-in sample of it, in which the subsidiary, locations, names and dates are invented for illustration.

The sample has nine lines, in this order: Record types, Subsidiary, Locations, Parts, Part revision, Cost fields, Production work orders, Source of truth, and RFQ stale after.

Two of those lines carry more nuance than a yes or no. Record types assigns every ERP record type a status. "Present" and "absent" are joined by a third, "present, none for this plant", which describes a type that exists in the account yet holds nothing belonging to the plant. The sample applies it to `itemfulfillment`. Source of truth is written entity by entity, so one system need not supply everything. In the sample, items and sales orders come from the NetSuite connector, while work orders come from an export of the MES, the system in which some plants run production.

Directly beneath those lines sits a table headed `### Approved normalizations`. Each row holds one rule, under five columns: Rule, Source spelling, Matches, Approved by and Date. The sample shows two kinds of rule. A "format drift" rule lets `4471B` match `PN-4471-B`, and a "leading zeros" rule lets `451` match `00451`. This table is not asked about at onboarding; the `data-consolidate` skill writes a row each time the user says yes to a fix.